**The `verify` skill's live test for copilot-kit-ag-ui**

The `verify` skill of the copilot-kit-ag-ui demo, in Anthropic's claude-quickstarts repository, gives Claude a procedure for when real Anthropic credentials are available. The first command runs once; the second starts the dev servers:

```sh
ant apply agents environments
npm run dev
```

Claude then opens http://localhost:5173 and sends a prompt that triggers a visual tool, for example "show me a growth projection for $500/month at 7%". The last step is to confirm that the chart renders inline.